**FTO Triager and Infringement Triager**

The FTO Triager (FTO means freedom to operate) is an agent in the `ip-legal` plugin of Anthropic's Claude for Legal repository. It gives a structured first look at potentially blocking patents, and the result is triage, not an opinion. The Infringement Triager works across trademark, copyright, patent and trade secret, and it gives factors, not a finding. Their commands, in order:

```
/ip-legal:fto-triage
/ip-legal:infringement-triage
```